**Three advantages claimed for filling PDF forms in a live viewer**

A success message alone does not show a user that a value went into the correct box of a PDF form. Seeing the value appear there does, and that is one argument for filling forms in a live viewer. Two more arguments accompany it: fields lacking useful names or labels can be recognized visually, and mistakes are easy to fix. These three points are the case that the `/pdf-viewer:fill-form` command, in the PDF Viewer plugin of anthropics/knowledge-work-plugins, makes for itself against programmatic form filling.